Organizations that a cloud platform manages have no access to the IP allowlist endpoints of the Claude Admin API (beta) and receive 403 or 404. One of an unsupported type, such as a former Claude Enterprise organization, receives 400 `organization_type_not_supported`. A call made inside a Claude sandbox with restricted network access must be sent from outside the sandbox, as signaled by 403 `sandbox_egress_restricted`. Where Anthropic sets the organization's list, reading is allowed and replacing is not, so contact Anthropic support when you see 403 `ip_allowlist_changes_disabled`.